Only one host is allowed by the artifact sandbox, according to the Claude for Manufacturing plugin's style guide (`shared/artifact-style.md`), and that host is Google Fonts. The plugin's HTML pages fetch three typefaces from it, which fill the tokens `--font-display`, `--font-body` and `--font-mono`: IBM Plex Sans Condensed, IBM Plex Sans and IBM Plex Mono, in that order.

```html
<link rel="preconnect" href="https://fonts.googleapis.com">
<link href="https://fonts.googleapis.com/css2?family=IBM+Plex+Sans+Condensed:wght@500;600&family=IBM+Plex+Sans:wght@400;500;600&family=IBM+Plex+Mono:wght@500&display=swap" rel="stylesheet">
```